**Troubleshooting: the Claude Enterprise audit log shows chat activity but not what was said**

*Symptom.* An Owner of a Claude Enterprise organization exports the audit logs, finds rows about conversations and uploads, and sees identifiers where they expected chat text.

*Cause.* Audit logs record that an action happened. The title and content of chats and projects aren't available in audit log exports; only their unique identifiers are exported.

*What the rows do show.* Three events follow a conversation: `conversation_created`, `conversation_renamed` and `conversation_deleted`. Each has the entity type `chat_conversation`, meaning a chat with Claude that is either standalone or part of a project, and each was added on 2024-09-04. The creation and deletion events list no event info fields, so an absence of details there is normal. Only `conversation_renamed` lists a field, `new_name`, defined as the new name for the conversation.

Uploads appear separately as `file_uploaded`. That event dates from 2024-09-04 as well, and its affected entity has the type `file` instead of `chat_conversation`.

*What to do.*

- To follow one chat, match its rows on the `uuid` field inside `entity_info`.
- To see whether a chat belongs to a project, check the entity's metadata for `project_uuid`, which is given when relevant.
- To obtain chat inputs and outputs, ask a Primary Owner, who can export them through data exports.

If an expected row is missing, check its age first, since an export aggregates only the past 180 days.